The owner of a small furniture-hardware shop is drafting her first formal request for prices on stamped brackets and wants a list of what each supplier must fill in.

The supplier-quote-request skill in the Claude for Manufacturing plugin has a bid-comparability reference that says to mandate this bid structure:

- Unit price at each stated quantity
- Tooling and NRE (one-time engineering charges), priced separately
- Tooling ownership
- Lead time, split into first article and production
- Minimum order quantity
- Currency, explicitly
- Price validity period
- Exclusions or assumptions, listed rather than implied

The reference gives reasons for several items. Minimum order quantity frequently turns out to exceed the quantity quoted, and exclusions and assumptions are "where the surprises live." Requiring the same fields from every supplier lets her compare the offers as the suppliers actually made them.